# Prompt Review: Four Requests for Claude Artifacts

An artifact is something Claude makes to stand on its own, such as a document, deck, design, dashboard or prototype. It appears in a dedicated window alongside the chat. These review notes improve four requests.

**"Summarize our Q3 results."**
This asks for content, so it gets a chat reply. Name the deliverable: "turn our Q3 results into a one-page doc for the leadership team." That yields an artifact to share and keep working on, provided Claude Docs is turned on for the paid plan, and by the admin on Team and Enterprise. To be certain of getting an artifact, add "Create this as an artifact."

**"Build a budget tracker."**
The request is good but thin. A better version lists the features: "Build a monthly budget tracker where I can input expenses by category, see a pie chart breakdown, and get a warning when I'm over budget."

**"Make a flowchart of our process."**
The audience is missing. "This flowchart is for new employees" produces different design choices from "This flowchart is for the engineering team."

**A deck request before any analysis has been discussed.**
Timing matters, because the best artifacts come at the end of a conversation, once Claude understands the problem. Claude uses the context it has, including shared files, the conversation so far, project knowledge and connected tools, so a deck requested after an analysis starts from that thinking.

Requests can be typed in any conversation, where the composer's Output menu offers a design, slides or a doc. The Artifacts tab is the other entry point: pick a design, deck or doc and describe it.